A news-tagging service validates its schemas against a checklist written for Claude Opus 5.6. Now some traffic will go to Claude Haiku 4.5, and the developer asks whether a second checklist is needed.

The general JSON Schema limitations of structured outputs still apply to Claude 5.5 and earlier models, so the list carries over with three amendments:

1. Most keywords outside JSON Schema, such as OpenAPI's `nullable`, are accepted. Later models return an error for them, so they shouldn't be relied on.
2. Output can differ from an `enum` or `const` value in capitalization, so the code that reads tags should ignore case.
3. `"$ref": "#"` is accepted outside `$defs` and `definitions`, but Claude can't nest a value there. The output holds an empty or invalid value, and no error is raised.